Oleksandr, a wedding photographer, found that messages from a venue he works with kept landing in the wrong smart category, one of the groupings Spark sorts mail into, while a persistent cold-caller kept getting through. He wanted both fixed without digging through menus.

With the Spark plugin from the Claude marketplace, Claude can reclassify smart categories and manage contacts. For a contact, Claude can block or accept them, set their category, mark them as important or primary, and toggle auto-summary. Oleksandr could ask Claude to block the cold-caller and mark the venue as important. Contact management is part of write access, so it works only on accounts where he has enabled that access in Spark Desktop > Settings > AI Agents.